The decision about when to retrieve a URL belongs to Claude rather than to application code. On a supported model such as `claude-sonnet-5-6`, two things inform that decision: what the prompt asks for and which URLs are available in the conversation. After the Claude API brings back the content, Claude studies it and writes an answer, which may include citations since they are optional. A developer gets this behavior by including the web fetch tool in the request.